At an events agency, staff archive each claude.ai project once its conference ends. The developer building an internal inventory of cost labels planned to skip those shelved projects, guessing that they were out of reach.

They can stay in the inventory. Project tags are key-and-value labels, such as `cost_code` set to `CC-4410`, that group Claude Enterprise usage and cost. The Admin API for them, in beta for eligible Claude Enterprise organizations, reads and sets an archived project's tags like any other project's. The ordinary Python SDK call applies:

```python
client = anthropic.Anthropic()

project_tags = client.beta.organization.apps.projects.tags.retrieve(
    "claude_proj_01KGp4eZNug9ri4kE35RSppq"
)

for key, value in project_tags.tags.items():
    print(f"{key}: {value}")
```

An untagged project returns `{}` for `tags`. Setting a tag on an archived project won't reclassify the conference's past spend, because a tag counts in reports only from the time it's set.